**Filling the "unknown failure" branch of an error handler**

The error handler at a recycling pickup company maps each error code to advice for the administrator. Some rejected edits to Claude's web access rules carry no code at all, and the screen shows a blank message.

The edits go to domain entries, a Bundle's allow and block rules, in the Claude Tag API (beta, Claude Enterprise organizations only). A `400` with no error code has several possible causes that the handler can check against the request it sent:

1. `action` switched between allow and block without `ports`, `methods`, and `path_patterns` in the same request.
2. A list in `match` had fewer than 1 or more than 100 items.
3. A path pattern fell outside 1–1,024 bytes.

Two other `400` responses do carry codes: `domain_read_only` for changing a read-only entry and `domain_limit_exceeded` for a Bundle that holds 500 entries.